**The 49-hour ceiling on assertion lifetime**

176400 seconds, or 49 hours, is the highest limit a federation issuer can have on the gap between an assertion's `iat` and `exp` claims, and the lowest is 1 second. Both claims are required, and an assertion with no `iat` gets rejected. The limit that applies to a particular issuer is exposed by the Anthropic Terraform provider as `max_jwt_lifetime_seconds` in the `anthropic_federation_issuers` data source.